**Q: If I leave off the end date on the Claude Enterprise `usage_report` endpoint, I assume I get everything up to today?**

Only when your start is recent enough. On the legacy `GET /v1/organizations/analytics/usage_report` endpoint, `ending_at` is optional. When you omit it, it defaults to the earlier of two moments: now, or `starting_at` plus 31 days. A start date three months ago therefore returns 31 days of token usage, not three months. Setting `ending_at` yourself doesn't lift the limit, because a range may span at most 31 days. Split a longer period into several requests.

`ending_at` is exclusive, so this request covers all of March 2026 and none of April:

```
GET /v1/organizations/analytics/usage_report?starting_at=2026-03-01T00:00:00Z&ending_at=2026-04-01T00:00:00Z
```